Juggling five logins for five brands, a developer at a cosmetics group worries about applying the new haircare brand's agent while signed in as a different brand. The haircare workspace was created minutes ago by a separate Terraform configuration.

With the Anthropic Terraform provider (beta), the credential decides where Claude Managed Agents resources land. One way to get a credential for the new workspace is a fresh login:

```
ant auth login --profile <new name> --workspace-id <id>
```

The guard against a mix-up is `workspace_id` in the provider block of the configuration that holds the agent:

```hcl
provider "anthropic" {
  organization_id = var.organization_id
  workspace_id    = var.workspace_id
}
```

Both variables are declared in the configuration. With a login, `workspace_id` does not pick the workspace. It makes the provider stop if the credential acts anywhere else, so the wrong brand's login ends the run.